**Q: Hi! I just inherited a service that calls the Claude API, and the previous owner left a comment with some throughput numbers. No idea if they're still accurate. How can I check?**

Open the Rate limits page in the Claude Console:

https://platform.claude.com/spending/rate-limits

It shows your organization's rate limits. On the Claude API, a rate limit is a maximum number of requests per minute (RPM) or tokens per minute (TPM).

The old comment may well be out of date. Rate limits come from the usage tier that your organization is on, and an organization can move to a higher tier over time. The monthly cost ceiling lives on a different Console page, Spend limits, at https://platform.claude.com/spending/spend-limits.